**Q: New to this. What actually happens behind the scenes when an agent hook triggers in Claude Code? Could it keep investigating forever?**

It can't run on without limit. An agent hook is a hook with `type: "agent"`, and when its event fires, the sequence goes like this:

1. Claude Code spawns a subagent and hands it your prompt together with the hook's JSON input, the context describing the event.
2. The subagent investigates using tools like Read, Grep, and Glob.
3. After up to 50 turns, it returns a structured `{ "ok": true/false }` decision.

That 50-turn ceiling bounds the investigation. Agent hooks are an experimental feature whose behavior and configuration may change in future releases, and command hooks are preferred for production workflows.